**Q: I switched to `with_raw_response` in the Anthropic Python SDK so I could see headers. I assume I now have to decode the body myself, or send the request again the normal way, to get Claude's message?**

Neither is needed. The raw response has a `parse()` method, and it gives back the `Message` object that a plain `client.messages.create()` call would have returned. One request supplies both the headers and the message:

```python
import anthropic

client = anthropic.Anthropic()
raw = client.messages.with_raw_response.create(
    model="claude-opus-5-6",
    max_tokens=1024,
    messages=[{"role": "user", "content": "Hello"}],
)
print(raw.headers.get("request-id"))
message = raw.parse()
print(message.to_dict())
```

Since `message` is the usual `Message`, any code you wrote to read `message.content` works on it without changes.